The bash command below places a Developer API key, the secret for calling the Claude API, in the environment of the shell where it is run:

```bash
export ANTHROPIC_API_KEY="sk-ant-..."
```

Replace the placeholder with your key. The SDK and the CLI then read `ANTHROPIC_API_KEY` automatically, though only within that shell session. Making the variable available in every new shell, or setting it on Windows, takes separate setup.